Two things happened at a catering platform after its last backup: staff deleted some old vault credentials, and they blocked a menu-costing agent from a supplier tool. A downgrade that restores the backup comes next.

On a self-hosted Claude Managed Agents release with workload authorization grants, the beta feature that gets each agent an OAuth access token, both actions must be redone after a restore. Repeat each deletion made after the backup, then stop the agent's access again:

1. Remove the MCP server's entries and toolsets from the agent and from each subagent that any of its versions lists.
2. Have the authorization server refuse them and revoke their tokens.
3. Restart your servers.
4. Revoke any other vault credential for that MCP server where it was issued.

Leave the agent's `wag` credential and its vault in place. An issued token can work until it expires, even if revoked.